**I'm seeing `user.custom_tool_result` events in my Claude Managed Agents stream that my code never sent. It starts with "user", so shouldn't it always be mine?**

The prefix is misleading in a session with async tools, the Managed Agents beta feature in which the agent makes tool calls from short scripts that it writes and keeps working meanwhile. There, your client is only one of three possible authors. The server writes a `user.custom_tool_result` event when it closes a call, which can happen at an interrupt, for example. One of the agent's scripts can send the event too. Remove any logic that treats each such event as an echo of a result that you submitted.